On its own, a non-nil `err` from the Anthropic Go SDK only says that a call failed. To find out whether the Claude API itself sent back a non-success status, and to reach the status code, request, response, error body JSON and request ID, unwrap the error into the SDK's API error type. That type is `*anthropic.Error`, and the standard library's `errors.As` performs the match.

```go
message, err := client.Messages.New(context.TODO(), anthropic.MessageNewParams{
	MaxTokens: 1024,
	Messages: []anthropic.MessageParam{
		anthropic.NewUserMessage(anthropic.NewTextBlock("Summarize this changelog.")),
	},
	Model: anthropic.ModelClaudeOpus5_6,
})
if err != nil {
	var apierr *anthropic.Error
	if errors.As(err, &apierr) {
		println("API error, request ID:", apierr.RequestID)
	}
	panic(err.Error())
}
fmt.Printf("%+v\n", message.Content)
```